**Q: What patent rights do contributors give me under the GPL v3.0?**

Section 11 ("Patents") of the GNU General Public License v3.0, reproduced for FFmpeg 7.0.2 in the anthropics/skills file THIRD_PARTY_NOTICES.md, has each contributor grant a non-exclusive, worldwide, royalty-free patent license. A contributor is a copyright holder who authorizes use under the License of the Program or a work it is based on, and the work so licensed is its "contributor version". The grant lets you make, use, sell, offer for sale, import, run, modify and propagate that version's contents under the contributor's "essential patent claims". These are claims it owns or controls, now or later, that permitted making, using or selling of its version would infringe. Claims infringed only through further modification of that version are excluded.